**Q: I've always assumed step-by-step instructions beat a plain list of requirements when prompting Claude. Is that right?**

Not always. Claude Academy's Claude with Amazon Bedrock course tried both approaches on a prompt for an athlete's one-day meal plan. The process steps version told Claude how to work: calculate calories first, then figure out macros, then plan timing, and so on. It scored 7.3, a significant improvement over the 3.92 earned by the baseline prompt without guidelines.

The quality guidelines version, which listed what the plan should contain (for example, protein, fat and carb amounts, with portion sizes in grams), scored 7.86. Both approaches were far ahead of the baseline, and in this test the list of requirements finished ahead of the steps.